**How to know the renewal took effect on every install**

Having written a new certificate and key to a Claude Enterprise MCP tunnel, you need evidence that the proxy is using them. On Helm, first see whether the pods are in `Init`; if so, deleting them makes them restart, and no log check follows. In all other cases, go through the installs one by one and read the `mcp-proxy` log, allowing up to 2 minutes from the write. The line that confirms success is `TLS certificate reloaded`.